**Worked example: a team's first day with Claude Code Action**

Priya is an admin of her team's GitHub repository, and the team uses the Anthropic API directly. Those two facts qualify her for the quickstart of Claude Code Action (anthropics/claude-code-action): only repository admins can install the GitHub app and add secrets, and the method is limited to direct Anthropic API users. She opens `claude` in her terminal and runs:

```
/install-github-app
```

The command guides her through the GitHub app and the secrets the action requires.

Later, a teammate named Tomas mentions @claude in a comment on a pull request and asks for a small fix. Nobody has specified an execution mode, and nobody needs to. Claude Code Action's intelligent mode detection selects the appropriate mode from the workflow context. The same mechanism handles issue assignments and automation tasks that carry an explicit prompt.

While the work proceeds, Tomas can follow it through the action's progress tracking. The visual indicators are checkboxes, and they update dynamically as Claude completes tasks.

Priya then plans an automated workflow that will run from written instructions instead of a mention. She configures it with the action's unified inputs, `prompt` and `claude_args`, which are aligned with the Claude Code SDK. Because this is an automation task with an explicit prompt, it falls under one of the contexts that mode detection recognizes, so she again leaves the execution mode unconfigured.